A Java agent with detailed tool definitions may want prompt cache control somewhere other than its system prompt. The Claude Java SDK allows that: a tool definition accepts it via `Tool.builder().cacheControl(...)`. Cache control can also be set once at the top level of the request instead of on a block or tool:

```java
MessageCreateParams params = MessageCreateParams.builder()
    .model("claude-opus-5-6")
    .maxTokens(16000L)
    .cacheControl(CacheControlEphemeral.builder().build())
    .addUserMessage("What is 27 * 453?")
    .build();
```

That top-level method belongs to `MessageCreateParams.Builder`, and its parameter type is `CacheControlEphemeral`.